`BAWS_ACCESS_KEY_ID` and `BAWS_SECRET_ACCESS_KEY` look like misspelled AWS variable names, but the extra "B" is intentional, and the project's README connects the reason to deployment. They hold the AWS access key and AWS secret key. Together with `ANTHROPIC_API_KEY`, which holds the Claude API key, they make up the three variables placed in a root-level `.env.local` file to configure Anthropic's Claude Customer Support Agent quickstart.